A running club's weekly newsletter tool calls `claude-opus-5-6` for a race recap. The developer has the `response` object in hand but cannot yet get the sentences out of `response.Content` to drop into the email template.

Each entry of `response.Content` in the Claude API C# SDK is a wrapper that has to be unwrapped before its text is read, and there are two ways to do it. The `.Value` property gives the underlying block, so a LINQ filter (with `using System.Linq;`) keeps only the `TextBlock` items:

```csharp
foreach (var text in response.Content.Select(b => b.Value).OfType<TextBlock>())
{
    Console.WriteLine(text.Text);
}
```

Alternatively, `TryPickText` tests one block at a time and hands back the text block when there is one:

```csharp
foreach (var block in response.Content)
{
    if (!block.TryPickText(out var text)) continue;
    Console.WriteLine(text.Text);
}
```

Either loop skips blocks that are not text.